**Q: In the OFL 1.1, does "Font Software" mean only the font files themselves?**

No, it can be broader. The SIL Open Font License (OFL) 1.1, as reproduced in THIRD_PARTY_NOTICES.md of the anthropics/skills repository, defines "Font Software" as the set of files released by the Copyright Holder(s) under the license and clearly marked as such. That set may include source files, build scripts and documentation. A related term is "Original Version," which means the collection of Font Software components as distributed by the Copyright Holder(s). So a build script that the holder released under the license and clearly marked is part of the Font Software.